Before rehearsal, a theater's lighting-cue assistant needs the cue spreadsheet, the crew's control scripts from GitHub and a store of notes carried over from earlier work. The developer has scripted the assistant to gather these itself during its first few minutes. Claude Managed Agents handles this through the optional `resources` array on `client.beta.sessions.create()`. It accepts three kinds of resource: files, GitHub repos and memory stores. All are attached at startup to the container, the isolated compute instance where the agent's tools execute.

The spreadsheet goes in as a file, the scripts as a GitHub repo and the notes as a memory store. Timing matters most for the last one. Memory stores are the exception to later additions, since `resources.add()` cannot attach them, so a store has to be listed in `resources` when the session is created.